When a Claude API request includes tools and says nothing further about how to use them, Claude decides for itself whether a tool call is needed. This suits an assistant with a web search tool, where some questions need a search and others can be answered from existing knowledge. The default has a name, `auto`, and it is one of the values of the `tool_choice` parameter. Writing `tool_choice={"type": "auto"}` in a `client.messages.create` call with the Anthropic Python SDK selects the same behavior explicitly.